Session sharing in Claude Code creates a link to a cloud session or a Remote Control session, and people who open the link can read the conversation. The feature covers those two session types. A claude.ai chat is shared through a different feature, which the Claude support article "Share and unshare chats" explains.